**Briefing: the StackHawk API plugin in the Claude marketplace**

StackHawk API is a plugin listed in the Claude marketplace, at claude.com/marketplace/plugins/stackhawk-api. Its job is to query the StackHawk platform API, the programmatic interface to the StackHawk platform. The listing names three purposes for those queries:

- security posture reporting
- findings analysis
- app management

According to the listing, the plugin also guides agents through three parts of the work: authentication, data retrieval, and result presentation. The guidance therefore covers gaining access to the API, fetching data from it, and showing what came back.

Under the heading "What's included", the listing shows a skill named "api". A skill here is a component that comes with the plugin and carries a description of when it should be used. The description of "api" says to use it when a user or agent needs to query the StackHawk platform for security reporting, findings analysis, or app management. Either a person or an agent can be the one with the need.

The same description lists triggers, which are phrases associated with using the skill. Among them are "stackhawk api" and "security posture". The first repeats the plugin's name in lowercase, and the second echoes the first of the plugin's three stated purposes. The marketplace page offers an "Add to Claude" link for the plugin.